Nothing ties a wedding-toast drafting app to any location, yet its solo developer picked the data center nearest his home out of habit. What he cares about is that the app answers on busy Saturday mornings.

Claude Models on Google Cloud (Google managed) has three endpoint types, each matched to a need:

- **Global** (`"global"`, recommended): maximum availability when data residency, meaning where requests are handled, is flexible.
- **Multi-region** (`"us"` or `"eu"`): data residency within a broad geography, with higher availability than a single region.
- **Regional** (such as `"us-east5"`): single-region data residency or strict compliance mandates. These endpoints serve Claude Sonnet 4.6 and earlier models only.

His app matches the first case. A global endpoint sends requests to any region with available capacity, so he changes the Python client:

```python
from anthropic import AnthropicVertex

client = AnthropicVertex(project_id="MY_PROJECT_ID", region="global")
```